**Who can get at past Managed Agents sessions?**

*Doing an access review. Where is session history kept, and what governs it?*

Claude Managed Agents (beta) keeps session history on Anthropic's servers, outside the sandbox, until you delete the session.

Three things limit it: the API keys for the workspace, the Developer and Admin roles in the Claude Console, and session deletion. For your review, that means looking at who holds the workspace's API keys, who has the Developer or Admin role, and which sessions have not been deleted. Managed Agents is not eligible for zero data retention (ZDR), except for self-hosted Managed Agents under Legacy ZDR.